Darnell maintains the firewall allowlist for a team that uses Amazon Bedrock in AWS GovCloud. Some developers are updating Claude Code, and he needs to know which hosts their terminals will call.

When the Enterprise Admin Console connection uses Amazon Bedrock in AWS GovCloud with no **Bedrock base URL**, Claude Code in the terminal must reach the FIPS endpoints, which Claude Desktop also uses:

```
bedrock-runtime-fips.<region>.amazonaws.com
bedrock-fips.<region>.amazonaws.com
```

Claude Code versions before 2.1.336 call a different pair:

```
bedrock-runtime.<region>.amazonaws.com
bedrock.<region>.amazonaws.com
```

Because older and newer versions run side by side during a rollout, Darnell allows both sets of hosts while developers update. An allowlist holding only the older pair would leave updated terminals unable to reach the FIPS hosts they need.